**We want live captions in our Zoom Video SDK app for Windows, and I'm not sure where the text actually shows up. Which callbacks should I look at?**

The feature is called live transcription, and the Zoom plugin's Windows reference lists five `IZoomVideoSDKDelegate` callbacks for it. Text arrives in `onLiveTranscriptionMsgInfoReceived` (a transcription message) and `onOriginalLanguageMsgReceived` (a message in the original language); both receive an `ILiveTranscriptionMessageInfo*`. `onLiveTranscriptionStatus` fires when transcription status changes, `onSpokenLanguageChanged` when the spoken language changes, and `onLiveTranscriptionMsgError` on an error, passing the spoken and transcript languages.

```cpp
void onLiveTranscriptionMsgInfoReceived(ILiveTranscriptionMessageInfo* info) override {}
void onOriginalLanguageMsgReceived(ILiveTranscriptionMessageInfo* info) override {}
void onLiveTranscriptionMsgError(ILiveTranscriptionLanguage* spokenLanguage,
                                 ILiveTranscriptionLanguage* transcriptLanguage) override {}
```